**`actor_ids[]` on the Compliance API activity feed**

`actor_ids[]` is an optional array parameter of `GET /v1/compliance/activities` in the Claude Compliance API. It narrows the results to activities performed by the listed actors. Currently only IDs of the form `user_...` are supported. To find valid IDs, list an organization's users with `GET /v1/compliance/organizations/{org_uuid}/users`. The parameter has an alias, `user_ids[]`, which exists so that this route matches other compliance routes. A request that carries both names gets the two lists merged.

```
GET /v1/compliance/activities?actor_ids[]=user_...
```